**Q: I break out of my loop on any `session.status_idle` from Claude Managed Agents, and sometimes the agent's work is left half done. Why would an idle session have more to do?**

A status of `idle` alone doesn't mean the turn is over. The `stop_reason` of the latest idle event decides. When `stop_reason.type` is `requires_action`, keep looping: for example, the session goes idle while waiting for your decision on a tool call. Break on any other stop reason, or on `session.status_terminated`. In TypeScript:

```ts
for await (const event of stream) {
  if (event.type === 'session.status_terminated') break
  if (event.type === 'session.status_idle' && event.stop_reason.type !== 'requires_action') break
}
```